Two equalities are shown to the user while a linked financial model is being completed. Assets must equal Liabilities plus Equity in every period, which is the balance check displayed once the Balance Sheet is built. Ending cash on the Cash Flow Statement must equal cash on the Balance Sheet, which is the cash tie-out displayed once the Cash Flow Statement is built. Claude is instructed to present both by 3-statement-model, a skill in Anthropic's anthropics/financial-services GitHub repository.